# Claude Code artifacts compared by role

Claude Code builds an artifact, a live and shareable web page, from the full context of a session: the codebase, the connectors and the conversation. No data sources have to be wired up and no infrastructure has to be stood up, because the page comes from what already exists. In its June 18, 2026 announcement, Anthropic suggested an artifact for each of nine roles. The ideas differ mainly in what they show and in which existing material they draw on.

| Role | Suggested artifact | Drawn from or tied to |
|---|---|---|
| Legal / open source | License audit of every third-party dependency, flagging copyleft | The repo |
| Privacy | Data-flow map of where personal data is collected, stored and logged | The code |
| Security | Findings from a review | Links to the exact line of code |
| FinOps / platform finance | Map of cloud resources and cost drivers | Infrastructure-as-code, such as Terraform |
| Software engineers | PR or bug walkthrough | The diff and the code around it |
| Designers and frontend engineers | Several UX directions for a screen | The team's real components |
| Staff engineers and architects | Map of how a service fits together | The real import graph |
| SRE and on-call | Incident page that grows during the investigation | Monitoring data and suspect commits |
| Engineering managers | Page of what actually shipped | Merged PRs |

Anthropic attaches a reason to several of these. Linking a security finding to its exact line makes the fix unambiguous. Building UX variations from real components means the chosen one is shippable. The import graph takes the place of a whiteboard for the service map, and the incident page becomes the postmortem.